A team deploying across several clouds may want one model that can change effort partway through a conversation everywhere the beta per-message effort feature is offered. Those places are Claude Platform on AWS, both Amazon Bedrock listings (including `bedrock-runtime`), both Microsoft Foundry hosting options, both Claude Models on Google Cloud options and the Claude API. Every other supported model is missing from at least one of these lists, which leaves Claude Opus 5.5 (`claude-opus-5-5`) as the only model on all of them.